`setMcpPermissionModeOverride()` in the TypeScript Agent SDK sets a stricter permission mode for one MCP server's tools, but the override is active only while the session runs in `bypassPermissions` or `auto` mode. Those are the modes that skip per-action prompts. Claude Code ignores the override when the session is in any other mode, which means the method can never widen what the session allows. It requires TypeScript SDK v0.3.187 or later and streaming input mode.